Before estimating a project, Tomás, a contractor building a virtual courtroom-practice app for a law school, lists the features it needs: camera, sound, screen sharing, text messages, participant control, recordings and custom signals. He wants to know where each one comes from.

In the Zoom Video SDK for Windows, the entry object `IZoomVideoSDK` hands out a helper object for each area. The Windows API reference in the Zoom plugin for Claude assigns them as follows. `getVideoHelper()` covers camera and video control, and `getAudioHelper()` covers mic and speaker control. `getShareHelper()` is for screen sharing, `getChatHelper()` for chat messaging, `getUserHelper()` for user management and `getRecordingHelper()` for cloud recording. Custom signaling goes through `getCmdChannel()`, which returns an `IZoomVideoSDKCmdChannel*`.

```cpp
IZoomVideoSDKVideoHelper* video = sdk->getVideoHelper();
IZoomVideoSDKChatHelper* chat = sdk->getChatHelper();
IZoomVideoSDKCmdChannel* cmd = sdk->getCmdChannel();
```

Each item on his list maps to one getter.